After each monthly webinar, a nonprofit's volunteer webmaster wants to see which recordings are in the replay collection, put the new one in and take an outdated one out. The Zoom Events API handles this through the `videos` sub-path of a Video On-Demand (VOD) channel. Three operations appear in the Events reference of the Zoom plugin, a partner-built Claude plugin in Anthropic's knowledge-work-plugins repository:

```
GET    /zoom_events/hubs/{hubId}/vod_channels/{channelId}/videos             ListVODChannelVideos
POST   /zoom_events/hubs/{hubId}/vod_channels/{channelId}/videos             AddVODChannelVideos
DELETE /zoom_events/hubs/{hubId}/vod_channels/{channelId}/videos/{videoId}   DeleteVODChannelVideo
```

Listing with GET and adding with POST share the collection path. Deleting targets a single video, which is why that path ends in `{videoId}`. Each path is relative to `https://api.zoom.us/v2`.